Narrowing or widening the sites that an agent's web tools may reach does not require starting a new session in the Claude Managed Agents beta. Once the session is `idle`, its `allowed_domains` and `blocked_domains` settings can be revised, and the revised lists stay in force from then until the session ends. Permission policies and the set of MCP servers can be changed the same way. All of these edits go through `sessions.update()`, which accepts full replacement arrays for `agent.tools` and `agent.mcp_servers`.